The Watch List in the business-pulse output template of Anthropic's Small Business plugin collects items that need the business owner's attention. Each bullet names a sender or source and adds a one-line summary of what needs attention. If there is nothing to report, the template tells Claude to write "No urgent threads detected." explicitly. The stated reason for that line is to let the owner know the check ran.